**Apache-2.0 and CC-BY-4.0 in MCP contributions**

Apache-2.0 and CC-BY-4.0 are the two licenses that cover contributions to the Model Context Protocol (MCP) project. Apache-2.0 applies to code and to specifications. CC-BY-4.0 applies to other documentation, meaning documentation that is not a specification. Although a specification is written text, it shares its license with code. This licensing split is among the project's ground rules.